Hiding thinking text does not reduce what a Claude API request with extended thinking is billed. The option for omitting that text, launched on March 16, 2026, left billing as it was; its purpose was faster streaming. Responses contained thinking blocks whose `thinking` field was empty and whose `signature` was kept, so multi-turn conversations retained continuity. The setting is the `display` field:

```
thinking.display: "omitted"
```